**Q: I'd like to try a customer-managed key on our EFS workspace and detach it if it gets in the way. Any catch?**

The catch is that you can't detach it. Attaching a customer-managed key to a workspace is a permanent change, with no undo.

Two side effects come with it. It can turn on Access Transparency, which records Anthropic personnel access to the data that feature covers, and that is permanent too. It also disables some features, so review what changes with a key before committing.

You are free to skip it. In the setup for Enterprise Frontier Safeguards (EFS, in beta) on Claude Platform on AWS, the customer-managed key is the one optional step.